Questions on kids' privacy or age assurance, answered for 200+ markets and with the law cited: that is what one Claude marketplace listing says its plugin provides. The figure of 200+ markets and the statement about citations are the listing's own claims. The plugin described is neimo., the regulatory research assistant for children's digital safety from k-ID.